**Can't find the `name` or `schema` argument in Java**

*I've written raw tool JSON for the Claude API for a year. Now I'm on the Java SDK's tool runner, and `BetaRunnableTool.of` seems to want only a class and a function. Am I missing a setter?*

You aren't. In the Java SDK's tool runner, which is in beta, the input class supplies what you used to type out. The SDK builds the JSON schema from that class, uses it to parse Claude's input, and names the tool by converting the class name to snake case, so `CalculateSum` becomes `calculate_sum`.

```java
@JsonClassDescription("Add two numbers together")
static class CalculateSum {
    @JsonPropertyDescription("First number")
    public double a;

    @JsonPropertyDescription("Second number")
    public double b;
}
```

One setting is applied without your asking: the SDK marks the tool `strict: true`, which means strict tool use is on.